**Renaming a tab or opening its menu by keyboard in Claude Docs**

Suppose a tab in a doc needs a better name and the doc's tabs are listed next to the text. Provided you can edit the doc, move to that row with the Up or Down arrow and press F2 to rename it. For the tab's menu, Claude Docs uses a different shortcut in this list: Shift+F10. Mac laptop users add the Fn key, pressing Fn+Shift+F10 to bring up the doc tab's menu.